**`workshop-pptx.environment.yaml`**

`workshop-pptx.environment.yaml` is the environment definition in the Eval-Driven Agent Development workshop of anthropics/cwc-workshops. It is handled like the agent's YAML file: the resource is created through the `ant` CLI and the returned `id` is added at the top of the file. One thing differs. According to the workshop's CLAUDE.md, Claude Managed Agents environments are not versioned, so this file gets the `id` only. Agents are versioned, and the agent YAML therefore records both `id` and `version`.